`discord-forum-post-design` is included in Discord Messages Skills by Automations.app, a Claude marketplace plugin of independent writing skills for Discord. The skill drafts four parts of a Discord forum post: the title, the first message, useful tags and follow-up questions. Its purpose is organized community discussions and support. The plugin drafts text only and does not send it.